To find the binary that runs Claude Desktop's chats, tasks, and Code sessions on a Mac, first determine which kind of install the device has. Standard installs use `~/Library/Application Support/Claude/`, while Claude Desktop on third-party (3P) uses `~/Library/Application Support/Claude-3p/`. Below either folder the subpath is identical, so the full location for a 3P install is:

```
~/Library/Application Support/Claude-3p/claude-code/<version>/<build-id>/claude.app/Contents/MacOS/claude
```

The file named `claude` at the end of that path is the agent helper.